**Q: I'm new to this. If I add the Flourish Connector to Claude, what do I have to give it, and what happens after that?**

You supply two things: your data, and a description of the insight you want to highlight or the story you want to tell. The Flourish listing in the Claude marketplace describes four steps that follow. The connector picks a suitable template, prepares the data, creates the visualization in your own Flourish account, and hands back an edit link. As the listing tells it, then, choosing the template and preparing the data are handled for you, and the link is how you reach the resulting chart to keep working on it.